**Can my MCP server send a Claude Code user to a browser sign-in, or only show forms?**

That depends on the connection. Elicitation is how an MCP server asks the user for input mid-task, either through a form dialog (form mode) or a link opened in the browser (URL mode). When Claude Code connects, the client capabilities it sends tell your server which modes it may request. Claude Code declares both modes like this:

```
elicitation: {form: {}, url: {}}
```

You get that declaration on connections that use MCP protocol revision 2026-07-28. On earlier revisions (2025-11-25 and older), you get it on connections to stdio, `sse`, `http`, and `ws` servers in the user's Claude Code MCP configuration, provided they run Claude Code v2.1.287 or later. Other earlier-revision connections allow form mode only.